When a web app needs testing, or its console logs need reading, the Claude Code VS Code extension can have Claude do the job in Chrome. The first step is to check the prerequisites for Claude in Chrome. After that, the user writes the task in the prompt box at the bottom of the chat panel and puts `@browser` in front of it, which marks the request as a browser task.